**My logs show requests to hosts my `url_policy` never approved. How did they get out?**

Not every request passes through the policy. In the beta browser toolset for the Python and TypeScript SDKs, `url_policy` (TypeScript: `urlPolicy`) checks only the URL in a `navigate` call. A link Claude clicks, a form it submits, a redirect, or an image or script on an allowed page can still reach a host the policy would refuse.

Block those hosts with egress rules on the container. If your driver supports request interception, also check these requests in its request hook, the function the automation library calls before each request. Don't count on the hook alone: one registered with Playwright's `context.route` misses WebSocket handshakes, service-worker requests and redirect hops.